For raw HTTP callers of the Claude API, `Content-Type` has one listed value, `application/json`, and the header is required. It declares that the request body is JSON. A cURL command supplies that body with the `-d` flag and supplies the declaration with `-H`. The same header line appears on basic message requests, on streaming requests and on requests that define tools.

```bash
-H "Content-Type: application/json"
```